`ads-report` is one of the components of the Hermoso Ads Reporting plugin for Claude. It pulls a single performance report, with Hermoso, across the ad accounts that the user owns and has connected. The platforms it covers are Meta, Google Ads, LinkedIn, TikTok, Microsoft Advertising, Reddit, Pinterest, X and ChatGPT Ads.